Someone at a subtitling studio archived a finished session while a slow timing check was still running. The worker then tried to hand in its result, and the developer's catch-all handler shut down the entire process.

Anthropic's Python reference loop for Claude Managed Agents (Python 3.11+, `anthropic` 2.19.0+) sorts errors from `sessions.events.send` by whether anything can be done about them, where `sessions` is `AsyncAnthropic(max_retries=10).beta.sessions`:

```python
except APIError as error:
    status = getattr(error, "status_code", None) or 500
    if status in (401, 403):
        raise
    if status < 500 and status not in (408, 409, 429):
        print(f"Send refused, so dropping it: {error}")
        return
    await asyncio.sleep(10)
```

A 401 or 403 is fatal and gets re-raised. Any other refusal below 500, apart from 408, 409 and 429, is logged and the event discarded, since a repeat would get the same reply. A send to an archived session is an example. The three excepted codes and 5xx errors wait 10 seconds and retry.